**Rust and Bedrock: is anything extra needed for Claude Opus 4.6?**

*I'm building a Rust client for Claude on Amazon Bedrock's `bedrock-runtime` endpoint. Credentials and a region should be enough, I think. Am I missing a step for Opus 4.6?*

One step is missing. The basic client comes from `anthropic::platforms::bedrock` as `bedrock::ClientBuilder::from_env().region("us-west-2").build()?`. Models numbered 4.6 or lower also require a default `anthropic-version` header set to `bedrock-2023-05-31`:

```rust
use anthropic::{
    platforms::bedrock,
    types::messages::{MessageCreateParams, MessageParam},
};

#[tokio::main]
async fn main() -> anthropic::Result<()> {
    let client = bedrock::ClientBuilder::from_env()
        .region("us-west-2")
        .default_header("anthropic-version", "bedrock-2023-05-31")
        .build()?;

    let params = MessageCreateParams::builder()
        .model("us.anthropic.claude-opus-4-6-v1")
        .max_tokens(256)
        .messages([MessageParam::user("Hello, world")])
        .build();
    let message = client.messages().create(params).await?;
    Ok(())
}
```

Keep the header whichever routing you choose. It applies to this US regional ID and equally to the global one, `global.anthropic.claude-opus-4-6-v1`.